The owner of a dog-training video library has a list of edits for the page where customers approve login with their Claude account: a shorter name, and possibly dropping an outdated logo altogether. He asks what must be in place before either goes to Anthropic.

With Sign in with Claude (beta), sending a change for review requires the OAuth app's homepage to be on a proven domain, one verified through a DNS TXT record in the Claude Console. The rename falls under that rule. The exception is a change that only removes the homepage or the logo, so deleting the logo by itself needs no proof, while pairing it with the rename does.

Removing the homepage carries a separate cost. Adding, removing, or changing its hostname on a live app limits sign-in to test users, and changing it back doesn't lift the limit.